An industrial-maintenance company uses Claude Platform with its own Amazon S3 bucket. A developer checks for records of Anthropic viewing company data, finds none, and is about to note that the bucket's contents are accounted for.

That conclusion doesn't follow. The records she checked are Access Transparency's `anthropic_access` events in the Compliance API Activity Feed. On Claude Platform there is currently no Access Transparency record for data in customer-owned storage, so an empty result says nothing about the bucket.

Customer-owned storage is the Enterprise Frontier Safeguards arrangement in which Anthropic's systems write Sealed Safety Data to the customer's bucket and read it back to run automated safety monitoring. For an Amazon S3 bucket, the place to look for Anthropic's calls is AWS CloudTrail in the company's own AWS account.